**Reasoning that carries one way between Haiku models**

Silent removal, with no error returned, is what happens to certain thinking blocks (reasoning content) when a conversation steps down a Haiku version. The API takes them out because the receiving model can't read them. The case in question is a Messages API request to Claude Haiku 4.5 whose history contains thinking blocks from Claude Haiku 5.5. The reverse move, from Claude Haiku 4.5 to Claude Haiku 5.5, keeps the reasoning.